**How to prepare an organization for intent.md**

In Anthropic's AI-native SDLC playbook (August 2026), an `intent.md` is a markdown proto-spec that an idea's originator produces by brainstorming with Claude. The play that creates it has no prerequisites, but it needs three pieces of infrastructure. This is how to put them in place.

1. **Give non-engineers Claude access.** The playbook names claude.ai or Cowork.

2. **Agree on a template.** It can cover the problem, the proposed outcome, affected users and systems, constraints, and open questions. The template can be encoded as a skill, which a technical team member sets up and a lead signs off.

3. **Choose a shared home for intent.** The home is version-controlled, and the product owner watches it. For a single product, the simplest choice is an `intent/` folder in the product repo, which keeps the chain of artifacts beside the code derived from it. In a monorepo, use a directory. Create a dedicated intent repo only when intent spans many repositories, because the playbook considers the overhead unjustified otherwise.

4. **Stand up the home and set write access.** This is a one-time task for the platform or engineering team. A technical team member creates the home and decides who can write to it, since many contributors will come from across the organization.

5. **Connect Claude to version control.** Once the repository exists, a connector to the version-control system (GitHub, for example) lets Claude commit markdown files on a contributor's behalf from claude.ai or Cowork. People with no git experience therefore don't have to use git directly.